Take a 60-second limit and a reply that Claude needs two minutes to produce. Without streaming, the attempt runs out of time, since the Claude API holds the headers until the response is complete; the limit also includes reading the body. With streaming, only the wait for response headers is counted, so the limit does not cut off a stream once it is under way. File downloads are likewise limited only while waiting for headers. That is how the Anthropic TypeScript SDK applies its per-attempt `timeout` option.

```typescript
const client = new Anthropic({ timeout: 60 * 1000 });
```